**Allowing one MCP tool while a wildcard asks for the rest in Claude Desktop**

Suppose a policy sets `ask` on the wildcard `"*"` and also sets `allow` on one tool by its exact name. In Claude Desktop's Chat and Cowork, the exact-name `allow` has won since v18.57950.1, released 2026-12-08. With the built-in Microsoft 365 connector, origin matters for tools that send mail, change events or post in Teams: naming such a tool with `allow` counts when device management or the Admin Console supplies it. These rules are written in `toolPolicy`, inside the managed configuration key `managedMcpServers`.